**Q: Who is Medgate, and how big is their operation?**

Medgate is a telemedicine provider, described in Anthropic's Claude Code case study as one of Europe's largest. It connects 2.5 million patients to doctors remotely across two countries, Switzerland and Germany. Patients reach those doctors through mobile apps, phone consultations and integrations with healthcare systems. During peak winter periods the company handles approximately 3,000 consultations daily; that figure applies to the winter peak and is not given as a year-round average. The case study describes this as critical healthcare infrastructure that needs both agility and absolute dependability, which is the setting in which Medgate piloted Claude Code.